Three `using` directives, a client and one awaited call are enough for a C# program to request schema-following JSON from Claude Opus 5.6. The shape comes from an ordinary record (a plain class works too), which the Claude C# SDK converts into a JSON schema and then transforms.

```csharp
using Anthropic;
using Anthropic.Models.Messages;
using Anthropic.Services;

var client = new AnthropicClient();

var response = await client.Messages.Create<Meeting>(new MessageCreateParams
{
    Model = Model.ClaudeOpus5_6,
    MaxTokens = 1024,
    Messages = [new UserMessageParam { Content = "Extract the meeting: budget review, held remotely." }],
});

public record Meeting
{
    public string Topic { get; set; } = "";
    public bool Remote { get; set; }
}
```

This structured outputs call uses the generic `Create<T>()` overload.